A newly hired software architect at a travel booking company has inherited a handful of AI agents and no security plan. He needs an order of work, and something consistent to raise each time the team reviews a design.

Anthropic's guide "Zero Trust for AI Agents" gives architects and engineers a sequence based on its three-tier framework. They start at the Foundation tier, validate their controls, and advance through the tiers as their deployments scale. Validation is its own step in that list, so the architect checks the controls he has built as well as adding new ones.

For reviews, the guide says to treat the "impossible vs. tedious" test as a standing design review question, meaning one that is asked regularly rather than once. The guide pairs this advice with the expectation that threats will evolve and that defenses should evolve too.